**Comparison: queueing, steering, interrupting and resuming in Claude Code**

Early versions of Claude Code, Anthropic's terminal coding tool, added four different ways to control a session. They differ in what the user does and when.

| Action | Version | What it added |
|---|---|---|
| Interrupt | 0.2.70 | One press of ESC immediately interrupts Claude in Auto-accept mode |
| Queue | 0.2.75 | Pressing Enter queues additional messages while Claude is working |
| Resume | 0.2.93 | `claude --continue` and `claude --resume` return to a conversation where it was left off |
| Steer | 0.2.108 | Messages sent while Claude works steer it in real time |

Queueing and steering both involve typing while Claude is busy, but the 0.2.75 feature lined messages up, whereas the 0.2.108 feature let them redirect work in progress. Resuming carries a condition. Version 0.2.100 made db (database) storage optional, and missing db support disables both `--continue` and `--resume`.

The same releases widened what a session could draw on. From the user's side, 0.2.75 allowed @-mentioning files to add them directly to context, dragging or copy/pasting image files into the prompt, and running one-off MCP (Model Context Protocol) servers with `claude --mcp-config <path-to-file>`. From Claude's side, 0.2.70 opened up network commands like `curl` and multiple web queries in parallel, 0.2.93 supplied a Todo list for staying on track and organized, and 0.2.105 added web search. Version 0.2.105 also relocated system and account status to `/status`.